**Q: How do I describe a weather lookup tool inside an MCP sampling request so the model can call it?**

Add a `tools` array to the params of the Model Context Protocol's `sampling/createMessage` request, giving the definition a `name`, a `description` and an `inputSchema`:

```json
{
  "messages": [
    {
      "role": "user",
      "content": { "type": "text", "text": "What's the weather like in Paris and London?" }
    }
  ],
  "tools": [
    {
      "name": "get_weather",
      "description": "Get current weather for a city",
      "inputSchema": {
        "type": "object",
        "properties": { "city": { "type": "string" } },
        "required": ["city"]
      }
    }
  ],
  "toolChoice": { "mode": "auto" },
  "maxTokens": 1000
}
```

The client MUST return an error for `tools` or `toolChoice` unless it declared `ClientCapabilities.sampling.tools`. Sampling, where a server has the client run the LLM, is deprecated as of protocol version 2026-07-28 (SEP-2577) and stays specified for at least twelve months.